`ChatMessage` is the interface that the React `Chat` example in the partner-built Zoom plugin (anthropics/knowledge-work-plugins) uses for messages in a Zoom Video SDK for Web chat.

```typescript
interface ChatMessage {
  id: string;
  message: string;
  sender: { userId: number; name: string };
  timestamp: number;
  isPrivate: boolean;
}
```

An array of these objects is held in component state. Four other state values sit beside it: the input value, the chat privilege (starting at `ChatPrivilege.All`), the list of receivers, and the selected receiver, which is typed `number | null` and starts as null.